**I've heard domain capture in Claude Enterprise is permanent, so I'm nervous about touching anything domain-related. How do I turn on the connector restriction, and am I stuck with it afterward?**

You aren't stuck with it. The connector restriction is separate from domain capture, which indeed can't be reversed once enabled. The restriction can be turned off at any time.

To enable it:

1. Scroll to the Connector domain restriction section.
2. Toggle on "Restrict verified-domain connectors to your enterprise."

From then on, Claude accounts outside your Enterprise can't make new connections to supported services with an email address on your verified domains. You need a verified domain first, and you must be an Owner, a Primary Owner, or in a custom role with Identity & Access set to Manage.